**Opening a personal environment to the organization**

An Owner whose own Claude Code cloud environment already suits the team can make it visible to all members, who can then start sessions in it. Existing sessions and scheduled tasks carry on unaffected, because the environment's ID stays the same. This works on Team and Enterprise plans and excludes the **Default** environment. In the environment selector, open the environment for editing and share it from the **Who can use it** row.